`allowed_domains` is a command parameter Claude can use in Claude Code's `auto` permission mode while Bash sandboxing is on. Claude names a host you haven't allowed in that parameter, and the classifier, which makes approval decisions in `auto` mode, reviews the host together with the command. Hosts that Claude didn't name can be blocked. The classifier also decides on unsandboxed commands needing approval, apart from actions that no mode auto-approves.